Priya maintains an internal Python service and keeps a note for her team on which models their coding assistant uses. After an update, she noticed that asking for the fast option no longer gave her the older model she had written down.

Claude Code 2.1.219 explains the change. That release added Claude Opus 5, model ID `claude-opus-5`, and made it the default Opus model at the time. Opus 5 came with 1M context, and fast mode was priced at $10/$50 per Mtok (million tokens). The release also removed Opus 4.7 from fast mode, so the `/fast` command applied to Opus 5 and Opus 4.8 from then on.

Priya's note needed one more line. In the same version, the claude-api skill was updated to default to Claude Opus 5, with a migration path from Opus 4.8.